**Cutting the cost of bulk requests to Claude**

*We have a huge pile of product descriptions to run through Claude, and nobody is sitting around waiting for the answers. I assumed we'd just loop over the Messages endpoint. Is there a cheaper way?*

There is. The Claude API includes the Message Batches API, which processes large volumes of Messages requests asynchronously with a 50 percent cost reduction. A Messages request is the kind you would otherwise send to `POST /v1/messages`. The batch endpoint is:

```
POST /v1/messages/batches
```

Because processing is asynchronous, it suits your case, where volume is high and no user needs an immediate reply. A live conversation still belongs on the Messages API.